**My manager asked for a cloud-by-cloud view of the Claude Fable family and classifier refusals. What goes in it?**

A classifier refusal is a response that a safety classifier declined, identified by `stop_reason` set to `refusal`. For the Messages API, the cloud platforms fall into three groups:

| Claude Fable models listed | Platforms |
| --- | --- |
| Claude Fable 5.2, 5.1 and 5 | Amazon Bedrock (bedrock-runtime), Claude Platform on AWS, Claude Models on Google Cloud (Anthropic managed and Google managed), Microsoft Foundry (hosted on Anthropic) |
| Claude Fable 5.1 and 5 only | Amazon Bedrock |
| None | Microsoft Foundry (hosted on Azure) |

Amazon Bedrock is therefore missing just Claude Fable 5.2, while Azure-hosted Foundry is missing the whole family.